If every step of a task critically depends on the exact details of all the steps before it, replacing the history with a summary removes material that the next step relies on. The Claude Cookbook calls such work highly iterative refinement, and its tutorial of November 24, 2025 advises keeping it away from SDK-based context compaction. That feature, set through `compaction_control` in the Claude Agent Python SDK, fits tasks whose phases build on summaries rather than raw details. With Opus 4.6, the recommended form of compaction is the server-side one.